"What do I write for the model?" a developer asks while porting a board-game rules assistant to AWS. The agent is being defined in Terraform for Claude Managed Agents on Amazon Bedrock, and the draft has only an informal model name as a placeholder.

On Amazon Bedrock, the Anthropic Terraform provider (`anthropics/anthropic`, in beta) expects an agent's model to be given as an inference profile ID. An example is:

```
us.anthropic.claude-sonnet-5-5
```

The placeholder is replaced with the full ID, including the `us.anthropic.` part in this example. This form applies when the provider block sets `platform = "bedrock"`, together with `aws_region` and `aws_account_id` and without `organization_id`. The agent must use one of the provider's Amazon Bedrock types, and its exact arguments are on that resource's Terraform Registry page.